# Chapter Notes: What Prompt Caching Saves and How the Meters Show It

Each turn of an agent built on the Claude API resends the system prompt, the tool definitions and all prior turns. Prompt caching bills the already-cached part at the model's cache-read rate, a small fraction of base input. Anthropic's published runs rank it as the largest cost lever on every model and benchmark measured, with agent-loop cost falling several-fold at high hit rates. Those results are directional rather than guaranteed.

**Scope of the saving.** Automatic caching amortizes only inside one conversation, and on its own it can be a pure surcharge. Many independent conversations that share a static prefix need an explicit breakpoint, meaning a `cache_control` marker the developer places. So do prefixes whose layers change at different rates. In the worked example in Anthropic's cookbook, one explicit breakpoint on the static system prefix roughly halved cost per task across a queue of independent tasks. Agent loops are best served by that breakpoint plus top-level automatic caching for the tail.

**Evidence.** Code review cannot establish that caching works; the usage fields in responses can. On a warmed-up loop:

- `cache_read_input_tokens` dominates regular `input_tokens`.
- `cache_creation_input_tokens` is about one turn's worth, not the whole conversation.

The reading is taken again after every change to prompt assembly.

**Benign misses.** Two patterns depress the read share without any defect. Input that is mostly unique to each request can never cache, and concurrent batch processing produces misses as an artifact. Neither is a cache-breaker (a change that invalidates the cached prefix), and neither has a fix.